**Where the message types for Python MCP prompts come from**

A prompt function in a Python MCP server has to return a list of messages for the client to send to Claude, so it needs message types before it can be written. Annotating the return value as `list[base.Message]` and building a user message with `base.UserMessage(prompt)` both depend on one import, which brings in `base` from `mcp.server.fastmcp.prompts`:

```python
from mcp.server.fastmcp.prompts import base

prompt = "Your goal is to reformat a document to be written with markdown syntax."
messages = [base.UserMessage(prompt)]
```